Only one event ends the generate-and-review cycle in the Claude Cookbook evaluator-optimizer recipe (December 2024): the evaluator's verdict equals `"PASS"`. A verdict such as NEEDS_IMPROVEMENT or FAIL leads to another generation and another evaluation. The recipe sets no cap on rounds, so an evaluator that never passes the work leaves the `while True` block running. On PASS, the caller receives the final result and `chain_of_thought`, the list of attempts. This control flow, starting from a first attempt generated up front, lives in the Python function `loop`.

```python
result, chain_of_thought = loop(task, evaluator_prompt, generator_prompt)
```